The full price list on the Claude Platform Pricing page (https://platform.claude.com/docs/en/about-claude/pricing) includes batch discounts and prompt caching rates. Batch API requests are 50% off. Caching rates need a lookup per model, because no single cache read figure holds for all of them: reads cost 10% of the base input price in general, 5% on models such as Claude Sonnet 5.5 and Claude Opus 5.6, and 2.5% on models such as Claude Fable 5.2. Both sets of numbers feed a cost estimate for batched or cached work.